**Pairing session: finding the things called "Beta" in the Anthropic C# SDK**

*Ines:* I typed `client.Agents` to start on Managed Agents. Is that the right entry point?

*Tom:* Go one level down. Managed Agents is in beta, and the C# SDK puts it under `client.Beta`. You get `client.Beta.Agents`, `client.Beta.Sessions`, `client.Beta.Environments` and related namespaces.

*Ines:* Then `BetaRefusalFallbackHandler` hangs off `client.Beta` as well?

*Tom:* No. That class comes from the `Anthropic.Helpers` namespace, and it goes into `Handlers` on the client. It supplies a refusal fallback, meaning another model gets the request that was declined.

```csharp
var client = new AnthropicClient {
    Handlers = [new BetaRefusalFallbackHandler { Fallbacks = [new("claude-opus-4-8")] }]
};
var fallbackState = BetaFallbackState.Create();
using (fallbackState.Use()) { ... }
```

*Ines:* What are the last two lines for?

*Tom:* State is tracked per conversation. `BetaFallbackState.Create()` produces it, and `using (fallbackState.Use())` sets its scope.

*Ines:* Why not just send the beta `Fallbacks` request parameter?

*Tom:* The platform decides. That server-side parameter has a `"default"` form and an array form, and both are documented for just two places: the Claude API and Claude Models on Google Cloud (Anthropic managed). Our deployment runs elsewhere, so the handler goes on our platform's client. The snippet shows it on `AnthropicClient`.

*Ines:* Does it suit every request?

*Tom:* There is an exception. When the model is `claude-sonnet-5-5` and the request sends `between_tools`, the handler is unavailable.